A data scientist generating a fake population for a simulation needs confidence that its mix of people resembles the real place. The team behind Sim Francisco, a Census-seeded model of San Francisco with 10,000 synthetic residents that took second place at Anthropic's June 2026 Build Day hackathon, faced that question. Claude Opus 4.8 wrote the project's entire front end and back end, and it verified the backend's behavior end to end. To verify the model's work, the team did not leave Claude on its own: they had it work alongside two other agents, a verifier and an adversarial agent. The aim of that arrangement was a backend that reproduced San Francisco's real demographic distributions.